**Q: If I tell Claude Sonnet 5.5 to stop spawning reviewer subagents at `max` effort, won't code quality drop? And how much would it save?**

In testing on coding tasks at `max` effort, quality didn't change and session cost fell by about a third. The system prompt addition, meant for `xhigh` and `max`, is:

```text
When the work the user asked for is done and its checks pass, stop and report. Don't start extra rounds of review or hardening on your own, and don't launch reviewer subagents unless the user asked for a review. If you think a deeper review is worth doing, say so at the end.
```

In those tests it stopped Claude Sonnet 5.5 from launching reviewer subagents. The effect on the main agent is partial: review rounds that it starts by itself become less frequent, but they don't disappear entirely. The aim is to direct the thoroughness of those effort levels toward the task itself.